The launch script for a sports-statistics agent forwarded a credential variable into each job's container, but it always arrived empty. The developer was tempted to pass in the environment's master key instead.

In self-hosted Claude Managed Agents, `ant beta:worker poll --on-work` calls the spawn script once per claimed work item and sends the item as JSON on stdin. It does not set `ANTHROPIC_WORK_SECRET`, the per-session credential that the SDK worker uses, including for memory stores. The script has to extract and export it:

```bash
#!/bin/bash
ANTHROPIC_WORK_SECRET="$(jq -r '.secret // empty')"
export ANTHROPIC_WORK_SECRET
exec docker run --rm \
  -e ANTHROPIC_SESSION_ID -e ANTHROPIC_WORK_ID -e ANTHROPIC_ENVIRONMENT_ID \
  -e ANTHROPIC_BASE_URL -e ANTHROPIC_WORK_SECRET \
  my-sdk-worker-image
```

Do not pass `ANTHROPIC_ENVIRONMENT_KEY` into the container, since it gives access to every session in the environment. Send the secret only to the sandbox serving that session, and never log it. The secret alone suffices from Python SDK 1.5.0, TypeScript SDK 0.125.0 or Go SDK 1.72.0.